**`image_url_resigned` and `media_content_changed`**

`image_url_resigned` is a pattern and `media_content_changed` is a kind in the Claude API's preserved thinking diagnosis. They apply to an image or document with a URL source whose block changed or whose bytes differ from the first fetch. The prefix check, which verifies the conversation ahead of a replayed `thinking` block, compares the bytes and not the URL string. A rotated URL that serves the same bytes is fine. URL re-signing and re-upload code is where to look when this diagnosis appears.